**Sizing the server for very long event logs**

A greenhouse operator has one monitoring agent that takes a turn every few minutes in a single session, and its history has grown to about 30,000 turns. The operator wants that session to keep going after self-hosted Claude Managed Agents moves from 0.16.0 to 0.20.0.

Size is the risk. As a guide, 10,000 turns take about 140 MB, which puts this history near 420 MB. When upgrading from 0.16.0 or earlier, a session with hundreds of megabytes of events can end permanently unless two changes are made:

1. Raise `limits.max_event_read_bytes` past the size of the session's events.
2. Add server memory.

Both steps are required, so the operator raises the limit above the estimate and gives the server more memory as part of the same preparation.